**Will the tunnel proxy forward to any IP I put in a route?**

*I assumed a route entry is all it takes. One of our upstreams is outside private address space.*

A route alone isn't enough there. The MCP tunnel proxy (Claude Platform, research preview) validates upstream IPs, and its default permits connections only to the RFC1918 private ranges. Two settings change that:

- `upstream.allowed_ips` defines the IPv4 CIDR ranges or single addresses the proxy may connect to.
- `upstream.disable_ip_validation`, `false` by default, turns upstream IP validation off entirely when set to `true`.

The two are mutually exclusive, so pick one. For a single known server, including its address in `upstream.allowed_ips` keeps validation active while permitting that upstream.